Priya runs marketing for a small payroll software company, and her CEO wants to see on one page how two rivals talk about themselves next to how her company does. The `/competitive-brief` skill in the marketing plugin of Anthropic's knowledge-work-plugins GitHub repository builds this into its brief as a Messaging Comparison Matrix. Each company gets a column, and five rows set them side by side:

| Dimension | Your Company | Competitor A | Competitor B |
|---|---|---|---|
| Primary tagline | ... | ... | ... |
| Target buyer | ... | ... | ... |
| Key differentiator | ... | ... | ... |
| Tone/voice | ... | ... | ... |
| Core value prop | ... | ... | ... |

One condition matters for Priya. The skill tells Claude to include the user's own company only if the user provided positioning context. To get her column, she should describe what she sells, to whom, and her value proposition.